**The sample burst rule for Security posture fires during our normal attestation cleanup. Am I allowed to retune it?**

*A dozen edits in an afternoon hour is routine for us.*

Yes. The threshold of 10 and the 1-hour window in Anthropic's sample are both examples, and you should choose both from your organization's own activity. The aim is to alert when one person makes more attestation changes in a short time than is usual for you. The sample, run over Compliance API Activity Feed activities stored in your security information and event management (SIEM) system, is:

```sql
type == "org_security_control_attestation_updated"
AND actor.type == "user_actor"
| group by organization_uuid, actor.user_id over a sliding 1 hour of created_at
| where count(distinct id) >= 10
```